**Q: I often paste my own work into Claude and ask "is this correct?" What does the discernment-nudge skill want to happen if Claude's review leaves something unresolved?**

It wants Claude to raise that question inside the review, right where the issue is, and stop there. Anthropic's discernment-nudge skill (anthropics/skills on GitHub) gives a timezone Claude doesn't know or a schema it can't see as examples. More broadly, the skill skips its closing follow-up questions whenever a user asks Claude to check or review something of theirs. The review is itself the discernment step, so suggesting the user re-check what Claude just checked would be circular. Moving open questions into a closing "worth a second look" list, the skill says, turns the review back into homework for the user.